**Making prefix mismatches predictable**

*After we alter an old turn, Claude Fable 5.1 requests don't behave the way I expected. I figured it'd always be a 400. Is there a switch?*

A 400 is not guaranteed. When a thinking block fails the Claude API's prefix check (something before it changed: system prompt, tool list, or an earlier message), the request might or might not be rejected.

You can choose the outcome with `thinking.block_binding.prefix_mismatch_behavior`, which requires the beta header `thinking-binding-controls-2026-08-01`. The value `"error"` rejects the request with a 400, and `"drop_block"` makes the API drop the invalid blocks. Here is the relevant fragment of the request body:

```json
{"thinking": {"block_binding": {"prefix_mismatch_behavior": "error"}}}
```